After a reorganisation, a university's facilities developer has to look at how the meeting room sites are arranged overall and then revise that arrangement. The Zoom Rooms API calls this the location structure. The Zoom plugin's `rooms.md` reference, in the anthropics/knowledge-work-plugins repository, lists a read operation and an update operation on a single path.

```
GET https://api.zoom.us/v2/rooms/locations/structure
PUT https://api.zoom.us/v2/rooms/locations/structure
```

Reading uses `GET`, with the operation ID `getZRLocationStructure`. Updating uses `PUT`, with the operation ID `updateZoomRoomsLocationStructure`. The developer should note two details: the path ends in the fixed word `structure` and takes no `{locationId}`, and the update method is `PUT`, whereas a location's profile and settings are updated with `PATCH`. The exact scopes are on the Zoom API Hub page for each operation.